The virtual microphone example in the Zoom plugin's Windows Meeting SDK skill plays a WAV file into a meeting. It opens the file in binary mode, skips the standard 44-byte WAV header with `seekg`, and sends chunks through the stored sender, `audio_sender_`. The channel argument is `ZoomSDKAudioChannel_Mono` or `ZoomSDKAudioChannel_Stereo`. The audio parameters passed must match the WAV file.

```cpp
std::ifstream file(audio_source_, std::ios::binary);
file.seekg(44, std::ios::beg);
SDKError err = audio_sender_->send(buffer.data(), bytesRead, sampleRate,
                                   ZoomSDKAudioChannel_Mono);
```